After a board-game rules referee switched to sending only each player's latest question, its developer assumed that the long rulebook in the system prompt was now cached too. Nothing was.

Message threads (Claude Messages API, beta header `message-threads-2026-08-12`) and prompt caching are separate choices. Without the optional top-level `cache_control`, later turns still carry only the new messages, but nothing is cached unless you add cache breakpoints yourself. Setting it asks for prompt caching on each turn. With the Python SDK thread helper, where `rulebook` is a string:

```python
thread = client.beta.messages.thread(
    model="claude-opus-5-6",
    max_tokens=1024,
    cache_control={"type": "ephemeral"},
    system=rulebook,
)
```

One condition remains even then. Caching starts only once the full conversation, counted together with `system` and `tools`, reaches the minimum cacheable length.